**Which fields tell me Claude's code is blocked on my tool, rather than finished?**

Two fields together: `stop_reason` on the response and `caller` on each `tool_use` block. In programmatic tool calling on the Claude API (requires code execution `code_execution_20260120` or later), a response paused for you has `stop_reason: "tool_use"` plus a `tool_use` block whose `caller` names a code execution version:

```json
{
  "type": "tool_use",
  "id": "toolu_def456",
  "name": "query_database",
  "input": { "sql": "<sql>" },
  "caller": {
    "type": "code_execution_20260120",
    "tool_id": "srvtoolu_abc123"
  }
}
```

A `caller` of `{ "type": "direct" }` marks a traditional tool call instead, which your client should also be ready to handle for any tool it defines. The programmatic tag reads `code_execution_20260120` even if your request declared `code_execution_20260521`.